An unresolved thread from a previous Claude review normally keeps adding to the totals: Code Review, Claude's managed GitHub pull request review service, includes open findings from earlier reviews in the per-severity counts on its `Claude Code Review` check run. That rule doesn't hold when a push led Code Review to keep an earlier result. In one such case, the earlier review has no Important finding (a bug to fix before merging) left open, and the counts omit earlier nits and pre-existing findings that are still open. The check run title for this case is `Code review skipped — no new changes`.